Which messages deserve to reach a ski resort's operations manager while an agent on Claude Fable 5 rebuilds the season's lift staffing plan? The developer has given the agent `send_to_user`, a client-side tool whose input the app shows to the user word for word without ending the agent's turn, and now needs a rule for its use.

The test is whether the manager must see the content exactly as written before the task finishes. Three kinds qualify. One is a deliverable, such as a drafted message to staff or a generated code snippet. Another is a progress update with specific numbers, such as 212 of 340 shifts filled. The third is a direct reply to a question the manager asked mid-loop.

Narration and internal reasoning stay out. Over-calling the tool for content that isn't user-facing defeats its purpose.